**Plugin copied to org-plugins, app relaunched, plugin not listed. Where do I look?**

Open the Claude Desktop diagnostic report and go to its **MCP servers** section. In Claude Desktop on 3P, that section says why a plugin from the system-wide `org-plugins/` directory is missing. Despite the section's name, it covers the plugin itself and not only servers.

The same section explains the related case where the plugin appears but one of the MCP servers listed in its `.mcp.json` file (the file where a plugin names its servers) is missing. Either way, start there before rearranging files.